Broken changes keep reaching the main branch of a volunteer-run open-source project, and the release manager wants problems caught at the moment a contributor says the work is ready to go in.

The validation agent template in the agent triggering guide of the plugin-dev plugin (repository anthropics/claude-plugins-official) fits this need, since it is written for validating code before commit or merge. A Claude Code agent built on it has two scenarios. In the first, the user's signal of readiness to commit is enough, and validation runs first so that any issues surface. In the second, the user simply asks for validation. The agent body carries both as prose bullets:

```markdown
## When to invoke

- **Pre-commit validation.** The user signals readiness to commit. Run validation first and surface any issues.
- **Explicit validation request.** The user asks for the code to be validated.
```